**Q: I've spent the last hour in Claude Code on a large model doing mechanical edits I can spell out exactly. I figure I could drop to a smaller model and lose nothing. Am I right?**

You are, according to Lydia Hallie's July 7, 2026 article on choosing a model and effort level in Claude Code. She recommends a smaller Claude model for routine work: edits you can describe precisely, mechanical changes, or questions about code that is already in context. In her words, "There's no reason to pay for capability the task doesn't need." If you're on the larger model and the work has been routine for a while, dropping down increases speed and typically reduces cost without affecting the quality of the output.